**Per-tool control over streaming of tool inputs**

*I thought the fine-grained-tool-streaming beta was all or nothing. Can I decide tool by tool whether Claude's tool arguments stream as they're generated?*

You can, with `eager_input_streaming` on each custom tool in the Claude beta Messages API. It has three states:

- `true` streams tool input parameters incrementally as they are generated. Types are inferred on the fly rather than buffering the full JSON output.
- `false` disables streaming for that tool, even if the fine-grained-tool-streaming beta is active.
- `null`, the default, uses the default behavior based on beta headers.

```json
{
  "name": "write_draft",
  "input_schema": {"type": "object"},
  "eager_input_streaming": true
}
```